`from_agent_name` holds the value `anthropic.advisor` on the `agent.thread_message_received` event that hands an advisor's advice to the primary thread in Claude Managed Agents (beta). The advisor is the model consulted mid-turn for strategic guidance. Each consultation runs in a thread that the platform spawns under that name and that terminates itself when done. Lifecycle events for the thread, such as `session.thread_created` and `session.thread_status_terminated`, carry the same name in a different field, `agent_name`.